# How a Claude Code mod test begins

A Claude Code mod test runs from the shell with `claude plugin test` and uses the test kit in `claude-code/testing`. The test function receives two arguments. The test's own `$` acts as Claude Code and fires events through the mod's hooks. The `on` function registers stubs, which are hooks that answer in Claude Code's place.

These two arguments have to be used in order. Every stub has to be registered before the test first calls anything on `$`. A later call to `on` throws an error such as `on("ui.render") after the test first called $`.

Each test also starts from a clean load. The mod's module is freshly loaded, none of its hooks have been called, and module-level variables hold their initial values. The `session.start` event is no exception: it doesn't run unless the test fires it. When another hook relies on what `session.start` sets up, fire it first:

```typescript
// Answers the event after the hook passes it on with next(e)
on('session.start', () => ({ cwd: '/work' }))
// Answers the hook's $.command.register call
on('command.register', () => ({ value: undefined }))
await $.session.start({ surface: 'terminal', isInteractive: true, cwd: '/work' })
```

The second stub matters when the `session.start` hook registers a command. Without it, `$.command.register` rejects with `no implementation for command.register` and the kit skips the hook, so the code after that call never runs. The test keeps going without failing at that moment. The skipped hook appears in the output block headed `the engine reported:` only if a later check fails.